**Q: How often do memory edits sync in the docker-memory quickstart? Can I change it?**

Every 15 seconds, and yes. The container in the claude-quickstarts docker-memory demo runs the Python SDK's `EnvironmentWorker`, which keeps the session's local memory directory in step with the memory store on the server. The worker reconciles the two on a 15-second interval, and it checks whether that interval has elapsed after each tool call. It also reconciles once more when the session ends cleanly. To change the cadence, set `memory_sync_interval` on `EnvironmentWorker`. That setting tunes the periodic interval, and the reconcile at a clean end happens in addition to it.